The letter structure in the ip-legal plugin's `cease-desist` skill (Anthropic's claude-for-legal repository) sets requirements for several parts of a cease-and-desist letter. The infringing conduct is described specifically: who, what, where, when and evidence. The demand is numbered, specific and proportionate, and the deadline gives a calendar date and a method of confirmation. The preservation demand covers documents, communications and metadata related to the accused conduct. The reservation of rights reads "without waiver of any claims or remedies, whether at law or in equity". The signature block names the approver from the practice profile, the plugin's configuration written during its cold-start interview.